**Review comments on a "reduce Claude API costs" pull request**

The pull request under review lowers effort, tightens budgets, turns off prompt caching, and adds client-side pruning of conversation history based on a cookbook recipe.

**On effort and budgets.** Please move these to a later change. Both are tradeoff levers, the group that also contains model choice and multi-model architectures. A tradeoff buys savings with intelligence and changes what the model can do. The levers that cost no quality should be applied first, because overshooting on a tradeoff damages output in a way those levers never do.

**On what is missing.** The quality-neutral levers, known as free wins, are prompt caching, input-token hygiene including a prompt audit, loop hygiene, output-token hygiene and batch processing. This branch has not worked through them yet.

**On disabling caching.** Restore it. Prompt caching lowers spend without lowering output quality and is meant to remain on permanently.

**On the history pruning.** Check this against the Preserved thinking page before merging. That page governs which edits to conversation history are valid on the Claude API. The client-side prune recipes in the cost guide and in the cookbook do not account for it, so matching a published recipe does not show that these edits are valid.

Requested changes: restore caching, verify the pruning, work through the free wins, and resubmit the effort and budget changes afterwards.